**Which stream events belong to a tool search?**

*Writing my own SSE parser for the Claude Messages API. What sequence should I expect from the tool search tool?*

First comes a `content_block_start` holding a `server_tool_use` block, with an id beginning `srvtoolu_` and a name such as `tool_search_tool_regex`. The search input follows in `content_block_delta` events of type `input_json_delta`:

```sse
event: content_block_delta
data: {"type": "content_block_delta", "index": 1, "delta": {"type": "input_json_delta", "partial_json": "{\"pattern\":\"weather\"}"}}
```

The stream then pauses while the search executes on the server. Next, another `content_block_start` carries a `tool_search_tool_result` block. Its `content` has type `tool_search_tool_search_result`, and the `tool_references` array inside names each discovered tool, such as `{"type": "tool_reference", "tool_name": "get_weather"}`. Claude carries on with those tools in the events that follow.